**I'm new to Claude plugins. If I add MSApps Mac Agent Hygiene, what pieces do I get?**

Three components come with it, according to its Claude marketplace listing. The first is Mac Agent Hygiene, which runs on your computer. The second is a skill named `mac-agent-hygiene`, meant for requests such as "clean up the Mac" or "free disk space". The third is a slash command, `/hygiene-status`, which gives a disk hygiene snapshot of the Mac covering free space, caches, stale worktrees and the state of the LaunchAgent, the plugin's daily job. The plugin as a whole is intended to keep a Mac that runs Claude Code agents from filling its disk.